A homework tutor picks reasoning settings per question: simple arithmetic gets one `thinking` value, and proofs get another. Midway through a student's session, the Claude API starts answering with a 400 error carrying the code `thread_fingerprint_mismatch`.

The tutor uses message threads (beta, header `message-threads-2026-08-12`), where a create request stores the conversation and each continue request sends only new messages. Some fields are fixed for the life of a thread, including `model` and `thinking`. A continue request that gives one of them a value different from the create request's gets this error.

Diagnosis is quick because the error message names the fields that differ. The developer can restore the original values on the continue request. If the new setting is really wanted, the tutor starts a new thread by sending the full conversation in a create request with the new value.